**I installed Anthropic's example-plugin out of curiosity. What would I have to say for its example-skill to kick in?**

The trigger conditions are written into the skill's `description` field in SKILL.md:

```yaml
description: This skill should be used when the user asks to "demonstrate skills", "show skill format", "create a skill template", or discusses skill development patterns. Provides a reference template for creating Claude Code plugin skills.
```

So the intended triggers are those three phrases or a discussion of skill development patterns. The body of example-skill, which belongs to example-plugin in anthropics/claude-plugins-official, adds that the skill applies when a request involves creating or understanding plugin skills, or when the user needs a skill template or reference.